A developer building a restaurant inventory assistant has a long supplier reference sheet and a script that checks order quantities. She wants both within Claude's reach and needs to know what each will cost in tokens.

Both can be bundled in an Agent Skill on Claude Platform, a directory of instructions and files that Claude uses through bash. Bundled files are the Skill's Level 3+ resources, loaded as needed, and they cost no tokens until Claude accesses them.

After access, the two kinds behave differently. A reference file loads into context when Claude reads it, so the supplier sheet's text takes up tokens from that point. A script runs through bash, and just its output enters context. For the quantity checker, she pays for whatever the script prints, while its source code stays outside the context window.